Leila administers Claude Code for an engineering department. Her add-on blocks certain settings changes and explains each refusal by pasting in the team's entire style handbook. On some laptops the explanation is cut short, and on others the blocking code fails.

The add-on is a mod, a plugin with event hooks. A hook's `drop` reason or a `config.set` `deny` reason is limited to 4,096 characters, and the result of exceeding that depends on the version. On Claude Code v2.1.292 or later, the end of the longer reason is cut, and the drop or deny still applies. On earlier versions, the hook fails instead.

Leila should keep each reason within 4,096 characters so that it works on every version. Putting the key sentence first also protects it, since the cut removes the end.